Tools available at the start of an agent session are not always the ones needed later. On Claude Haiku 5.5 and other preserved-thinking models, editing the `tools` set that was already sent invalidates the `thinking` blocks recorded against it. The Claude API offers mid-conversation tool changes through `tool_addition` and `tool_removal`. When the tool has to be defined within a message, that is a beta capability, and its identifier is `inline-tools-2026-09-15`.